Designs and decks made with Design and Slides (beta, turned on by administrators, version 6.6395.0 or later) in Claude Desktop for Claude for Government are kept on your computer, so they are available only there. This matters when you change machines: the zip file that moves your data to another computer leaves designs and decks out. Export the ones you want to keep before you move.